Automation usage passed augmentation for the first time as directive conversations climbed from 27% to 39% in eight months. A directive conversation is one where the user delegates a complete task. The cause could be better model capabilities or users learning to trust delegation, and the 2026 State of AI Agents Report leaves that question open. The figures were found by Anthropic's 2025 Economic Index.